**Q: The plugin directory our `command` source prints is huge and Claude Code won't install it. Options?**

Set `"mode": "link"` on the `command` plugin source. The limits of 256 MiB and 20,000 entries apply to copy mode only. In link mode, Claude Code puts a link to each top-level entry of the printed directory into the plugin's cache entry and loads the files where they are. It copies nothing and doesn't hash file contents, which suits a directory too big to copy, such as a rendered SDK export.

```json
{
  "name": "formatter",
  "source": {
    "source": "command",
    "command": "my-tool claude-plugin-path",
    "mode": "link"
  }
}
```

The directory must stay in place while the plugin is installed. Windows is excluded, because Claude Code refuses link-mode installs there; use `"mode": "copy"` on Windows.